An energy utility's platform engineer wants his nightly job to be the authority on which version of the outage-briefing plugin staff receive. He searches the plugin object for something that says whether his job or an administrator made the last choice, so that he can act only when needed.

The Claude Enterprise Plugins API has no such field. `served_version_pinned` tells him that the plugin is pinned (held on a chosen version), but nothing shows whether the pin was last set through the API or in claude.ai.

The job should therefore set `served_version_id` with `POST /v1/organizations/plugins/{plugin_id}` on every run, including runs where that version is already served. Each successful request sets the pin through the API again and cancels any wait, so a version held for its content scan is no longer served unchosen. The request needs an Enterprise Admin API key and accepts `write:plugins`.